An agent for a school timetabling product, built on the Claude API, kept failing tests because the grader looked for a file named `schedule.csv` that the task never mentioned. The developer's remedy was a twelve-step prompt dictating every action, and now each variant passes identically.

Both versions are badly specified eval cases, in opposite directions. The first is under-specified: a required output, filename or format is left unstated, so correct work can still fail. The second is over-specified: the prompt has become a step-by-step recipe that leaves nothing for the model to decide.

A sound case states everything the grader requires, here the filename and the CSV format, and leaves the approach to the agent. During a close read of sampled cases, the developer checks each one for both failures, alongside the question of whether two independent domain experts would agree on pass or fail.